# Questions and answers: first steps and prompting in "Claude on Google Cloud"

**Can Claude models be used through Google Cloud?**
Yes. Claude models can be set up and configured through Google Cloud's Agent Platform, and the Claude Academy course "Claude on Google Cloud" teaches how to do it.

**Where should a new learner begin?**
"Accessing Claude with the API" is the place to start for fundamentals. Authentication to the API and basic requests are covered there, along with conversation management, system prompts and the generation of structured output.

**Does the course teach how to write prompts?**
It does. Learners apply prompt engineering principles that include structuring prompts with XML tags, example-based learning and output control.

**How do learners find out whether a prompt works?**
The course teaches them to design and evaluate prompts with systematic testing workflows and automated grading techniques. Building systematic prompt evaluation pipelines is one of its stated activities.

**Which advanced Claude features are included?**
Four are named: vision capabilities, PDF processing, citation generation and prompt caching.

**Is a Google Cloud account the only access required?**
No. The account needs Agent Platform access, and a Claude API key is required next to it. The key is needed because the project in the Model Context Protocol section of "Claude on Google Cloud" calls the Claude API directly.